To give a program admin access to a single Claude Enterprise organization, sign in to claude.ai and go to https://claude.ai/admin-settings/api-access, which is also reachable as **API** under **Organization settings**. The **Keys** section has a **Create key** button. Click it, enter a name, pick the scopes, and finish with **Create**. You now have an Enterprise Admin API key, and its reach stops at the organization in which you created it.